**Our Claude-based assistant answers well early in a session, but after we've piled in lots of documents it starts missing details that are plainly there. We're under the token limit. What gives?**

What you describe matches a phenomenon called context rot: as the token count in Claude's context window grows, accuracy and recall degrade. Staying under the limit means your content fits, but it doesn't mean that adding more content helps. A larger window does let the model take on longer and more complex prompts, yet more context isn't automatically better. Deciding what goes into the context matters just as much as how much space you have. In your case, review the documents in each Claude API request and keep the ones that the current question needs.